# Why Branch Order Matters When Catching Claude API Errors

An HTTP status groups failures coarsely. A Claude API error response can also include an *error code*, a finer label stored at `error.details.error_code`. Status 429 shows the difference: the Messages API uses it for ordinary rate limiting and also when the monthly spend cap is reached, in which case the code is `enforced_spend_limit_reached`.

Python runs the first `except` clause that matches, so a handler should move from narrow cases to broad ones. If the 429 branch came first, it would take the spend cap error too. The rule is general for the SDKs: a branch for a specific code goes above any status branch and above a catch-all such as `anthropic.APIStatusError`.

This handler, which requires the latest version of the Anthropic Python SDK, separates four kinds of failure:

```python
import anthropic

client = anthropic.Anthropic()

try:
    client.messages.create(
        model="claude-opus-5-6",
        max_tokens=1024,
        messages=[{"role": "user", "content": "Name three sorting algorithms."}],
    )
except anthropic.EnforcedSpendLimitReachedError as e:  # one code
    print("Spend cap:", e.api_message)
except anthropic.RateLimitError as e:                  # any other 429
    print("Rate limit:", e.request_id)
except anthropic.APIConnectionError:                   # no response
    print("Network failure or timeout")
except anthropic.APIStatusError as e:                  # remaining error responses
    print(e.status_code, e.type, e.api_message, e.request_id)
    print(e.error_code, e.details)
```

None of these branches runs until the SDK's own retries, if any, have failed.

The last branch reads the response through attributes. `status_code` is the HTTP status, `type` comes from `error.type`, `api_message` from `error.message` and `request_id` from `request_id`. Two attributes are conditional: `details` mirrors `error.details` and `error_code` mirrors `error.details.error_code`, and each has a value only when the response supplies one.